A freelance mobile developer is building a tutoring app in React Native and wants students to enter a Zoom lesson from inside the app. She needs to know which call starts that. The Zoom plugin, a partner-built Claude plugin in the anthropics/knowledge-work-plugins GitHub repository, includes a React Native example for the Zoom Meeting SDK titled "Join Meeting Pattern." It has three steps: import `useZoom` from the package `@zoom/meetingsdk-react-native`, call it to get the SDK object, and await that object's `joinMeeting` method.

```tsx
import { useZoom } from '@zoom/meetingsdk-react-native';

const zoom = useZoom();

await zoom.joinMeeting({
  userName: 'participant-name',
  meetingNumber: '123456789',
  password: 'meeting-password',
  userType: 1,
});
```

For her tutoring app, she keeps this sequence and replaces the placeholder name, meeting number and password with the student's name and the lesson's details.